**Safety Cases API as the delivery path without a bucket copy**

The Safety Cases API is the only way your team gets Safety Cases, the cases Anthropic sends for your organization to review, when a workspace's **Safety Case and Transcript storage** reads **Not copied to your storage**. This applies to workspaces using Enterprise Frontier Safeguards (EFS), in beta on Claude Platform. An organization that lacks access to that API gets no Safety Cases under this value. Selecting a bucket for the setting is possible while you turn on EFS or afterward.